# The Skip all approvals mode in Claude Desktop on 3P

Claude Desktop on 3P, which administrators control through managed-configuration keys, uses permission modes to decide when Claude stops to ask the user. From version 20.3155.0, one of these modes is **Skip all approvals**, also known as bypass permissions mode. A task in this mode lets Claude use connectors, edit files, run shell commands, and open web pages with no prompt. No safety classifier reviews those actions, so the organization's data can be put at risk.

An administrator has to opt in by setting `skipApprovalsEnabled` to `true`; until then the mode is off. Once it is on, users can pick it for tasks and scheduled tasks in the Claude tab. It is unavailable in chats and project chats, and the key has no bearing on Code sessions.

The name overstates things slightly, because several checks remain. Each managed MCP server can carry a `toolPolicy` that marks tools `"allow"`, `"ask"`, or `"blocked"`, and a tool marked `"blocked"` stays blocked. Claude also continues to ask in three kinds of situations:

- **Certain tools.** These are tools the administrator set to `"ask"`, tools the user set to **Always ask**, and a built-in connector's write tool that has no policy entry.
- **Changes beyond the task.** Claude asks before adding another folder to the task, deleting files in a folder, saving a skill, or creating, changing, running, or deleting a scheduled task.
- **Certain websites.** Some sites in the built-in browser need approval, as do sites that Anthropic rates as high-risk in Claude in Chrome. Versions before 20.24353.0 can also ask about other sites in Claude in Chrome.